**New to the Claude Compliance API. When I list a project's attachments, some items have different fields than others. Should I check the filename extension to tell them apart?**

Check the `type` field instead. In the response from `GET /v1/compliance/apps/projects/{project_id}/attachments`, `type` is the discriminator, meaning the field that tells you which object shape you are holding. It has two values:

- `"project_file"` marks a binary file, represented as a `ProjectFile` object.
- `"project_doc"` marks a plain text document, represented as a `ProjectDoc` object.

The two shapes explain the differences you noticed. A `ProjectFile` carries `md5` and `size_bytes`, for example, while a `ProjectDoc` carries `updated_at`. Branch on `type` before reading the remaining fields.